# Annotated trace: from one line of Python to three API blocks

With programmatic tool calling on the Claude API, Claude writes a script that runs in a code execution container and calls the developer's tools from there. The feature needs the code execution tool at version `code_execution_20260120` or later and a supported model, such as `claude-opus-5-6`. This trace starts from two lines of such a script:

```python
rows = json.loads(await query_database({"sql": "<sql>"}))
print(f"Loaded {len(rows)} rows")
```

The tool appears as a function that is awaited and receives a single dict of arguments. Because this tool answers in JSON, the script decodes the result with `json.loads`.

**Block 1, from the API.** The `await` pauses the script, and the response carries the request:

```json
{
  "type": "tool_use",
  "id": "toolu_abc123",
  "name": "query_database",
  "input": { "sql": "<sql>" },
  "caller": { "type": "code_execution_20260120", "tool_id": "srvtoolu_xyz789" }
}
```

The `caller.type` value is a code execution version, which marks the call as coming from code. The `caller.tool_id` value names the code run that issued it.

**Block 2, from the application.** A `user` message answers with a `tool_result` whose `tool_use_id` is `toolu_abc123`, copied from the `id` above. Its `content` becomes the value of the `await`:

```json
{ "type": "tool_result", "tool_use_id": "toolu_abc123", "content": "[{\"customer_id\": \"C1\", \"revenue\": 45000}]" }
```

**Block 3, from the API.** No calls remain open, so the script ends and its printed line arrives in `stdout`:

```json
{
  "type": "code_execution_tool_result",
  "tool_use_id": "srvtoolu_xyz789",
  "content": {
    "type": "code_execution_result",
    "stdout": "Loaded 1 rows",
    "stderr": "",
    "return_code": 0,
    "content": []
  }
}
```

Here `tool_use_id` holds `srvtoolu_xyz789`, the same value as `caller.tool_id` in block 1. Matching those two fields shows which code run a tool call belonged to.